To let another person manage company-wide Claude settings such as SSO, verified domains, and groups, a parent organization owner gives them a parent role; parent admins can't choose owners or admins. That role is separate from child organization permissions and grants no sign-in to a child organization. In centralized management (Enterprise plans, beta), the owner selects "Add admin" on the Admin roles page at admin.claude.com, which also shows everyone currently administering the parent.